`event.stop_reason` decides whether a Python client for Claude Managed Agents (beta) leaves its event loop. In the pattern for an agent with a custom tool, the client opens `with client.beta.sessions.events.stream(session.id) as stream:`, sends the `user.message`, and runs `match event.type:` on each event. The `agent.message` case joins `block.text` from blocks whose `type` is `"text"`, and the `agent.custom_tool_use` case runs the tool. The last case checks the reason before breaking:

```python
case "session.status_idle":
    if event.stop_reason and event.stop_reason.type == "end_turn":
        break
```